**We're on Claude Console. Can we label projects with billing codes by API?**

*A colleague mentioned setting something like `cost_code` from a script. I assumed every Anthropic customer with admin access gets that.*

That capability is the Admin API for project tags, and it's limited to eligible Claude Enterprise organizations. A project tag is a label on a claude.ai project, such as `cost_code` set to `CC-4410`, and the API lets an organization's own systems set it. The feature is in beta, with the beta header `ce-project-tags-2026-10-09`. Being on Claude Enterprise isn't enough by itself, because the organization also has to be eligible. In a Claude Console organization like yours, break down cost by workspace with the Usage and Cost Analytics API instead.